Finding out who changed access to an organization-owned plugin in Claude Enterprise requires the Activity Feed. The installation setting that the Plugins API returns names no actor, and it lacks an `id` of its own, being located by plugin ID and target together. Watching the plugin's `updated_at` does not reveal the change either, since setting an installation preference does not alter that timestamp. The actor is found on the activity event `plugin_installation_preference_updated`.